**Q: I administer Claude Code for our company and want certain plugins already installed for our developers. My plan is to commit a `.claude/settings.json` to each repository. Will that do it?**

That plan won't pre-install them. A repository's project settings can enable a plugin for everyone who opens the repository, but they don't install it. For a plugin from an external source such as GitHub or npm, each developer would still need to run `claude plugin install <name>@<marketplace> --scope project`, and until then the `/plugin` **Errors** tab shows `Plugin "<name>" is on in project settings but isn't installed here`.

An organization that pre-installs Claude Code plugins for its users does so through managed settings instead, so that is where your pre-install configuration belongs.